`curl` can request a consistency proof from the Access Transparency transparency log (beta) through the Compliance API. A consistency proof shows that the latest log extends a signed checkpoint you kept. In this command, `-G` with `--data-urlencode` passes the kept checkpoint's tree size, 1180, as the `from` query parameter:

```bash
curl --fail-with-body -sS -G \
  "https://api.anthropic.com/v1/compliance/transparency_log/consistency" \
  --data-urlencode "from=1180" \
  -H "x-api-key: $ANTHROPIC_COMPLIANCE_ACCESS_KEY" \
  -H "anthropic-version: 2026-10-21"
```

The key in `x-api-key` is the same one, with the same scope, that you use for the Activity Feed.